GitHub issues on `anthropics/anthropic-sdk-rust` are the place for feedback about the Anthropic Rust SDK, the beta library that Rust applications use to call the Claude API. Three kinds of feedback go there: questions, bug reports and suggestions. Open a new issue at https://github.com/anthropics/anthropic-sdk-rust/issues.